After an AI system has its EU AI Act role and tier, the user is offered three ways forward: set a next review date in the inventory, produce a full impact assessment with `/ai-governance-legal:aia-generation`, or discuss obligations. The offer on obligations reads, "Want me to walk through obligations for this system? I'll do it in conversation — I don't derive them from a table." These offers make up Step 3 (Recommendations) of the `/ai-inventory` classification walk-through in the ai-governance-legal plugin.